**Q: Experienced with the Claude API, auditing a harness for thinking invalidation. We have context editing enabled. Does it go on my suspect list?**

Leave it off. The preserved-thinking prefix check, which verifies that the conversation before a replayed `thinking` block is unchanged, runs on the request as you sent it. Whatever the API adds or rewrites on its own side falls outside the comparison: context editing, server-side compaction, thinking clearing, and text the API injects itself. Your audit should concentrate on differences between the bodies your client transmits, captured at the HTTP layer. One server-side effect does count: a beta that makes the API inject a tool, such as code execution or the web-search fallback, changes the tool set.